Is schema-shaped JSON limited to Opus, Sonnet and Haiku models on Claude Platform? No. A request to `claude-mythos-5-2`, `claude-mythos-5-1`, `claude-mythos-5` or `claude-mythos-preview` can carry a JSON schema for the response to follow, and the same is true of `claude-fable-5-2`, `claude-fable-5-1` and `claude-fable-5`. These four Claude Mythos models and three Claude Fable models all support structured outputs.